Kwame, a freelance developer, has an hour free and wants the shortest possible path to a running agent before he commits to a longer guided build.

The examples bank in Anthropic's launch-your-agent skill, collected 2026-06-14, points to the Claude Managed Agents Quickstart and describes it as the minimal four-call launch. Its default agent, according to the bank, is a coding assistant that writes code, runs it and verifies the output file. The Quickstart also points to a command that Kwame can type inside Claude Code:

```
/claude-api managed-agents-onboard
```

That command is separate from `/launch-your-agent`, the educational skill that interviews a founder, scopes a v0 and explains each step, and is therefore more token-intensive than a purpose-built agent. The bank notes that live sources win over its own contents.